Copies of one custom Agent Skill can end up different when an update is uploaded to the Claude API but not applied in Claude Code or on claude.ai, because nothing carries custom Skills from one surface to another. Deciding which copy is authoritative is simple if the organization keeps the Skill's source files in Git as the single source of truth. Keeping the deployed copies consistent with those files then falls to a synchronization process that the organization builds itself.